**Showing reply-style formatted text from a Claude Code mod**

To make text in a mod's drawing look like one of Claude's replies, pass the string through a `text` prop, not `children`, on the `Markdown` element. Add a `key` if you also supply `onLinkPress`. For a block of code, the element is `Code`, and for a URL given as `href`, with a `label` if you want one, it is `Link`. A `ui.render` hook can use the three on every Claude Code surface.

```javascript
const { Link, Markdown } = $.ui.resolve(e)
Markdown({ text: '# Notes' })
Link({ href: 'http://localhost:3000', label: 'Local server' })
```